Deleting the `model` line from a Claude Tag channel's Terraform configuration erases the stored value on apply, and you can't get it back. The channel inherits the setting from then on. Omitting `enabled`, `instructions`, `environment_id` or `guest_policy` has the same effect, on workspaces too, although a direct API request would leave an omitted setting unchanged. These values go in the required `settings` argument, and `settings = {}` clears all five. That apply fails with `runner_pool_restricted` when a restricted runner pool is stored. The API is beta and Claude Enterprise only.